**Before you deploy: is your organization enabled for self-hosting?**

Running a Claude Managed Agents server yourself starts with having access. Check first whether one of your Claude Console organizations has it, because in that case signing in to the Console and switching to that organization is the step to take. If none does, access to self-hosted Claude Managed Agents has to be requested, and the request goes to your Anthropic account team.